A hobby game maker on Claude Pro keeps a hand-typed spreadsheet of every artifact he has built in Claude, with titles, dates and view counts. He would like an inventory that he doesn't have to maintain himself.

A Claude data export, started from Settings > Privacy on the web app or Claude Desktop, includes a list of artifacts with a link to each. The list can also carry details such as title, description, type, dates, view counts, and how many people each artifact is shared with. Two groups are left out: deleted artifacts, and legacy artifacts, meaning those made in a chat before September 16, 2026. His older pieces may therefore be missing from the list, although the text of a legacy artifact is usually in its chat.